**Our fiduciary-duty case is filed outside Delaware, but the company is a Delaware entity. Am I right that the claim-chart skill would still use Delaware's formulation?**

You are right. The claim-chart skill in Anthropic's claude-for-legal repository tells Claude to default to the Delaware formulation of breach of fiduciary duty for any matter involving a Delaware entity, regardless of forum. The skill calls Delaware's law the most-developed body of fiduciary-duty law and names three cases: *Aronson v. Lewis*, *Cede & Co. v. Technicolor* and *In re Trados*. The general baseline, drawn from the Restatement and common law, has three elements: fiduciary duty, breach and damages. What triggers the Delaware default is the entity, so the location of the court does not change it.